A staff engineer at a logistics company wanted a dependable helper for investigating flaky tests. Each time, she re-explained the role to Claude Code and added a plea at the end asking the helper to stick to a few tools. The wording drifted from week to week.

Custom subagents address both problems. A subagent is a delegated worker inside one Claude Code session that does a side task in its own context and returns a summary, which keeps logs and search results out of the main conversation. A custom subagent lets her define a reusable specialist once and control which tools it can use.

To set it up, she asks Claude to create the subagent with the role and tools she has in mind, or she edits the files in `.claude/agents/` or `~/.claude/agents/` directly.